Workload Identity Federation (WIF) on the Claude Platform works in two stages. First, a federation rule binds an external identity to a service account, which is a workload's own identity on the platform. Then, when the workload requests access, the Claude Platform verifies its signed OIDC token and matches the token's claims against the organization's federation rules. The platform finishes by issuing a short-lived access token bounded by the service account's roles.